**How examples in Zoom plugin skills handle credentials and machine-specific values**

An example that needs a credential should point to a key in `.env` instead of writing the value into the code. An absolute path from a contributor's own machine, such as `/home/your-user/...`, is never to be committed, and the same ban applies to endpoints specific to one machine. Both rules are items in the maintenance checklist that CONTRIBUTING.md tells contributors to use before merging changes to the partner-built Zoom plugin in anthropics/knowledge-work-plugins.